A travel-itinerary app routes hard requests to Claude Opus 4.6 and quick ones to Claude Haiku 4.5. After a developer adds the following setting to the shared request builder, the Claude Opus 4.6 calls succeed but every Claude Haiku 4.5 call fails with a 400 error:

```
inference_geo: "us"
```

The `inference_geo` parameter selects where inference runs, and models earlier than Claude 4.6 don't support it. A Claude API request to one of those models that includes the parameter returns a 400 error.

The fix is to make the builder conditional: include `inference_geo` only for Claude 4.6 and later models, and leave it out for earlier ones such as Claude Haiku 4.5. The cost model should split the same way. Earlier models always use standard pricing, while `"us"` carries a 1.1x multiplier on Claude 4.6 and later.